Mireille, a front-end contractor, keeps her team's shared tooling in a second folder and attaches it when she launches Claude Code with `--add-dir`. She answered the prompt that appeared, yet the folder's plugin marketplace never shows up and its plugins stay off.

The cause is a trust check in Claude Code v2.1.319 or later. Until trust is saved for an added directory, Claude Code skips that directory's `extraKnownMarketplaces` entries, the setting that declares which plugin marketplaces should exist. In an interactive terminal session it also skips `enabledPlugins` entries set to `true`, which declare the plugins that should be on.

Answering the prompt that `--add-dir` shows doesn't save that trust. Mireille has to start a session inside the tooling folder and accept the workspace trust dialog there, or set the trust key herself if no dialog appears.